**Where do I control what the agent's sandbox can connect to? I expected one network setting for all of Managed Agents.**

The control point depends on the environment type. Claude Managed Agents (beta) has two:

- In a **cloud environment**, where Anthropic runs the sandbox, network reach follows the network rules you set on the environment.
- In a **self-hosted sandbox**, where a worker program on your machines carries out bash and file tool calls, reach follows your own network policy.

Self-hosting therefore makes the worker hosts' network limits something you operate yourself. If a bash command on a worker should not reach the public internet, your policy has to block it. The web search and web fetch tools are a separate matter, because they run on Anthropic's side rather than in the sandbox.